**The `BetaConnectorRequestBlock` object**

`BetaConnectorRequestBlock` is the Claude API object that represents a Connector Request Block. Its job is to stop an organization's members from asking for one directory connector. The object has no ID of its own. It is addressed by `directory_connector.id`, the ID of the connector's listing in the connector directory. The Set Connector Request Block endpoint returns this object. It is part of the Connectors API, in beta for Claude Enterprise organizations only.